**Slow Git Bash startup and home folder deletion on Windows**

On some slow Windows PCs where starting Git Bash takes more than 10 seconds, Bash commands became faster, and passphrase-protected keys used with `ssh` on those machines now require an SSH agent. Separately, an `rm` aimed at the home folder is refused if written straight into a Git Bash command, though scripts, `bash -c` and PowerShell fall outside that check. Both changes shipped in Claude Code 2.1.348.